# Translating Claude Platform lever percentages into dollars

Percentages are easier to compare on a common base. The table below imagines a workload that costs $100 and applies one result from Anthropic's tests or published prices to it. Each result has its own baseline, so treat the rows separately.

| Lever | What the $100 represents | Resulting cost |
| --- | --- | --- |
| Data files through code execution | The data task without code execution, caching off | $8 |
| Batch API | The same requests at standard prices | $50 |
| Re-run failures at higher effort | Every task at `high` effort | About $60 |
| Advisor | The model alone, on a coding benchmark | About $210 |

**Code execution.** The 92% reduction came from a 25-question data task. Accuracy climbed from 7 correct to 25 of 25, and the run was faster. Prompt caching was off for that test.

**Batch API.** The Claude Batch API halves the price without touching quality. The condition is time: results come back within 24 hours, so it suits work nobody is waiting on.

**Re-running failures.** Effort is the setting that trades cost for intelligence. Starting lower and escalating only the failed tasks saved about 40%, with an equal or slightly better pass rate. Those failed tasks wait through a second attempt.

**Advisor.** An advisor is a second model consulted during a task. It is the one row where cost rises, to about 2.1 times the original, with about 1.4 additional calls per attempt on coding. The coding improvement was small and may be chance, and chart reading scored lower.

Your own dollar figures will differ, so record cost per task next to the score on tasks drawn from production logs.